Voltn's connector for Claude lets a user keep track of what happens to content on the Voltn file sharing platform. The user can check who viewed or downloaded a share, review the full activity of a file or folder, and look at its version history. Links can be extended or revoked at any time.